**How to match EFS stack outputs to the roles they name**

A customer who holds its own Amazon S3 bucket for Enterprise Frontier Safeguards (EFS) on Claude Platform can create it with a CloudFormation template that defines seven IAM roles for Anthropic. Here is how to go from the template to its outputs.

1. **Use the right file.** The customer runs only the file from the **Connect storage** dialog box in the Claude Console. Anthropic also publishes a copy for review, in which `o-xxxxxxxxxx` is a placeholder for Anthropic's AWS organization ID. Read that copy, but don't deploy it.

2. **Find the four outputs that aren't roles.** `BucketName` is the bucket, `BucketRegion` is the region shared by the bucket and its key, `KeyArn` is the KMS key that encrypts the bucket, and `TemplateVersion` has the value `"2"`.

3. **Pair each ARN output with a role.** Role names start with `anthropic-efs-${RoleDigest}` and end in a suffix.

| Output | Role suffix |
|---|---|
| `IngestRoleArn` | `-ingest` |
| `ReadRoleArn` | `-read` |
| `MaintenanceRoleArn` | `-maintenance` |
| `MediaErasureRoleArn` | `-media-erasure` |
| `VerifyRoleArn` | `-verify` |
| `TranscriptsRoleArn` | `-transcripts` |
| `ReviewRoleArn` | `-review` |

4. **Look at `VerifyRoleArn` to understand "Test setup".** That role serves "Test setup" and later checks. It may list `inventory/*` and `safeguards-data/inventory/*`, and it may read the bucket's tags and Intelligent-Tiering configuration. Its `ReadBucketConfiguration` statement covers location, versioning, lifecycle, encryption, public access block, ownership controls, object lock, request payment, replication, metrics, inventory and the bucket policy. It may also call `kms:DescribeKey` on the key that `KeyArn` names.